**Getting the session ID and cost from a Python Agent SDK run**

A Python script that runs a Claude Agent SDK agent often needs two values at the end: the ID for resuming the session and the total cost. Both arrive on the last message, a `ResultMessage`, as `session_id` and `total_cost_usd`, and the cost may be `None`. To reach that message, iterate asynchronously over `query(prompt=..., options=ClaudeAgentOptions(...))` and test each item's type.

```python
import asyncio
from claude_agent_sdk import query, ClaudeAgentOptions, ResultMessage


async def run_agent():
    async for message in query(
        prompt="what files are here?",
        options=ClaudeAgentOptions(allowed_tools=["Glob"]),
    ):
        if isinstance(message, ResultMessage):
            print(message.session_id)
            if message.total_cost_usd is not None:
                print(f"Cost: ${message.total_cost_usd:.4f}")


asyncio.run(run_agent())
```